Trimming a request down to essentials, a developer at a sailing-club newsletter service considers deleting the code execution tool. The app never asks Claude to run calculations; it only wants Word documents made with a packaged document capability.

The tool has to stay. That capability is an Agent Skill, here Anthropic's pre-built Word (docx) Skill, and in the Messages API, Skills run inside the container that belongs to the code execution tool. The tool supplies the place where the Skill operates, so it is part of any Messages API request that uses Skills, whether or not the prompt mentions code. The developer keeps the Skill's `type` and `skill_id` in `container.skills` and leaves the code execution tool in the request. On the Claude API, that runtime has no network access and offers only pre-installed packages.